An agreement under review may be privileged, confidential or both, and a memo analyzing it takes on the same status. Such a memo should circulate only within the privilege circle and have its work-product header removed before it is delivered externally. Anthropic's claude-for-legal `/ip-clause-review` skill applies these rules, and it has Claude place a role-dependent header at the top of the memo, taken from `## Outputs` in the practice profile at `~/.claude/plugins/config/claude-for-legal/ip-legal/CLAUDE.md`.